**The `hold_key` action**

`hold_key` is an action of the `computer` toolset in the Claude Messages API. It holds down a key or key combination for a specified duration. A call to it is represented by a `ComputerHoldKeyToolUseBlock`, whose `input` is a `ComputerHoldKeyInput`. Keys are written in the same syntax that the toolset's `key` action uses, in which "+" combines modifiers with a key.

```
ComputerHoldKeyToolUseBlock
  input: ComputerHoldKeyInput
  name: "hold_key"
  toolset_name: "computer"
```